The Amazon Bedrock account retention mode is a per-Region setting. An Enterprise Frontier Safeguards (EFS) platform, a company that serves Claude to its own end customers, needs it set to `aws_review` to give Claude Fable models or Claude Opus 5.6 to customers without EFS. The following command covers `us-east-1`, and the platform runs it again with the matching `--region` value for each other Region it uses.

```bash
aws bedrock put-account-data-retention --mode aws_review --region us-east-1
```